Halfway through connecting Claude Code to his team's Asana account, a backend developer wonders why he has to type the main command himself when Claude Code is already open in front of him. The `/asana-setup` command of the Asana plugin, from the anthropics/claude-plugins-official repository, explicitly instructs Claude not to run `claude mcp add`.

The reason is the `--client-secret` flag. It brings up a hidden TTY prompt, meaning a prompt that needs a real terminal, where the secret of the Asana OAuth app is entered. Claude's part is to print the steps for connecting to Asana's V2 MCP server. The developer's part is to open his own terminal and run this, with his Client ID filled in:

```bash
claude mcp add --transport http \
  --client-id YOUR_CLIENT_ID --client-secret \
  --callback-port 8080 \
  asana https://mcp.asana.com/v2/mcp
```